Marta's team extracts invoice fields with Claude from a Java service pinned to SDK 3.25.0. She wants to try newer models, and she keeps a list of every reason a response can end so that her dashboard labels each one.

Anthropic Java SDK 3.26.0, released 2026-12-21, added the models `claude-opus-5-6` and `claude-sonnet-5-6`. The same release added the `schema_enforcement_failed` stop reason, which belongs on her list, and thinking titles, which are in beta.

If her code uses beta messages, one more version matters. Version 3.27.0 (2026-12-22) added `schema_enforcement_failed` to the beta `stop_details` types. In 3.27.0 the beta `stop_details` also became a union of several types, so code has to check the type before reading a refusal's fields. Moving to 3.27.0 gives her both sets of additions.